**Two checks before allowing all pending calls**

Does the Claude Managed Agents (beta) session define custom tools? Does it run in a self-hosted sandbox? If either answer is yes, don't approve pending calls in bulk with the pattern below. If both are no, this Python SDK code confirms every waiting call each time the session idles with `requires_action`, and leaves the stream when the stop reason is `end_turn`:

```python
with client.beta.sessions.events.stream(session.id) as stream:
    for event in stream:
        if event.type == "session.status_idle" and (stop_reason := event.stop_reason):
            match stop_reason.type:
                case "requires_action":
                    for event_id in stop_reason.event_ids:
                        client.beta.sessions.events.send(
                            session.id,
                            events=[{"type": "user.tool_confirmation", "tool_use_id": event_id, "result": "allow"}],
                        )
                case "end_turn":
                    break
```

The approval event it sends is `user.tool_confirmation`.